**Q: New to this. A hardening checklist for MCP tunnels on Claude Platform says to enable SSO. What does single sign-on have to do with a network tunnel?**

It concerns the people who can change the tunnel. With MCP tunnels on Claude Platform, currently in research preview, the tunnels themselves, the federation rules and the service accounts are all managed in the Claude Console. Admins sign in there to modify them.

Enabling SSO (single sign-on) for your organization puts those admins under your identity provider's session controls. The session policies that you already enforce through that provider then apply to whoever can alter tunnels, federation rules or service accounts, which is why SSO is one of the recommended practices for any organization running MCP tunnels.